A data engineer at an insurance firm deploys a nightly job that reaches Claude through AWS. Nobody ever told the job which AWS region to use, and it ran fine. After she upgraded Anthropic's Python library, it failed with an error.

The job uses `AnthropicBedrock`, and its behavior changed in Anthropic's Python SDK 1.0. When no AWS region is configured, `AnthropicBedrock` now raises an error instead of defaulting to `us-east-1`. Her job had been relying on that default without anyone choosing it.

The fix is to configure an AWS region for the job. If she wants the region it was using before, that is `us-east-1`. This change is one reason Anthropic calls 1.0 a breaking release and advises checking before upgrading, and the migration guide has before-and-after snippets for it.